**Q: So Binti's AI scores foster and adoptive families and flags which ones are suitable, correct?**

No. Felicia Curcuru, co-founder and CEO of the child welfare technology company Binti, described the opposite for Binti's Claude-powered product. In Anthropic's case study she said: "The AI accurately captures what families say and places it in the right form fields, but it never makes judgments about whether a family is suitable." She said its purpose is to support social workers with more accessible information and less administrative burden, and not to make decisions on their behalf.